The Archera connector, which links Claude to AWS, Azure and Google Cloud commitment portfolios, lets users explore savings and spend. The figures available are daily savings, costs, premiums, rebates and total cloud spend, and they can be viewed over any range. Users can also reach invoices and allocation/showback reports through the same connector.